Listing environments through the Anthropic Terraform provider needs no mandatory input, because the schema for that lookup has no required arguments. Three optional settings adjust it: a list of strings for extra beta header values (`betas`), a Boolean for archived environments (`include_archived`) and a number that caps how many items are fetched (`max_items`). These are the arguments of the data source `anthropic_beta_environments`.